**The `ant` CLI with a self-hosted Claude Managed Agents server**

The `ant` CLI calls the hosted Claude Managed Agents service unless `ANTHROPIC_BASE_URL` and `ANTHROPIC_API_KEY` direct it to your own server. For the Docker Compose stack, set them from the `compose` directory in a terminal kept for `ant`, and run `docker compose` commands in another one:

```bash
export ANTHROPIC_BASE_URL=http://127.0.0.1:8400
export ANTHROPIC_API_KEY=$(grep '^CMA_SERVER__API_KEY=' .env | cut -d= -f2)
```

The key here is the server API key, `CMA_SERVER__API_KEY`, and not your Claude API key.